Marisol runs a small hot sauce company and has a shortlist of names for a new product line. Before she pays a designer for labels, she wants to check current U.S. trademark filings from inside Claude, where she already does her planning.

GleanMark fits this need. It is a plugin listed in the Claude marketplace, and its listing describes it as "Live USPTO trademark search, conflict screening, and TTAB and office-action research across 14M records." TTAB is the Trademark Trial and Appeal Board, whose proceedings and opinions the plugin covers along with USPTO filings.

Marisol opens the GleanMark page at claude.com/marketplace/plugins/gleanmark and selects "Add to Claude". She can then ask Claude whether each name on her list is already taken in her category. Public research of this kind needs no GleanMark account.